**Taking a service account out of a workspace on the Claude Platform**

To remove a service account from a workspace's members through the Claude Platform Organization API, an administrator first needs the right credential, because an Admin API key will not be accepted. The request must carry an OAuth access token scoped to `org:admin`, which a workload identity federation rule can supply, as can this command:

```
ant auth login --scope org:admin
```

With the token in hand, the caller sends `DELETE /v1/organizations/workspaces/{workspace_id}/service_accounts/{service_account_id}`. The operation is named Delete Service Account Workspace Member.